On the captioning workstation at a news agency's photo desk, one keyboard shortcut opens an app launcher and the dock has a terminal icon. A developer is about to let Claude type captions there and hasn't given either a thought.

Both matter with the beta computer toolset in the Claude Python and TypeScript SDKs. If a terminal, run dialog, or launcher has keyboard focus, the `type`, `key`, and `hold_key` tools run whatever Claude types. A click can also start a program. Captioning needs none of these, so they should be kept off the desktop.

Should a later task really need one, two precautions apply. A person approves keyboard input and clicks through `confirm`, the callable the developer passes to approve or refuse each call. The desktop is also isolated so that a command can reach no further than the task needs.